Claude for Word, the Microsoft Word add-in for Pro, Max, Team, and Enterprise plans, can be used for legal contract review. One example prompt is "Summarize the key commercial terms: parties, term, governing law, and anything off-market." Another is "Flag provisions that deviate from standard market position, ranked by severity." Verify the results against your firm's playbook and standard positions, because the add-in is not recommended for replacing legal judgment.